**Developers on Max plans don't appear in my Claude Code report**

*Half our engineers log in to Claude Code with their Max subscriptions. They use it all day, yet the Claude Code Analytics API shows nothing for them. Did I miss a parameter?*

No parameter will bring them in. When a person signs in to Claude Code with a Claude subscription plan, such as Pro, Max, Team, or Enterprise, that usage is attributed to their claude.ai organization. The Claude Code Analytics API reports usage authenticated against your Claude Console organization, so it doesn't return subscription sign-ins.

For your Max users, OpenTelemetry export is the route that applies, since it works on any plan. The alternatives are plan-limited: the claude.ai Analytics dashboard needs Team or Enterprise, and the Claude Enterprise Analytics API is for Enterprise only.